"We'll document it after launch" is the standing promise on Dmitri's backend team, and it is rarely kept. Conventions live in senior developers' heads, and every test and function is typed by hand.

Claude Academy's AI-native SDLC playbook identifies this as the traditional Build stage of the software development lifecycle (SDLC): tests and code are handwritten, and documentation is written after the main development happens. In the AI-native Build stage, AI generates the tests and the code. Institutional knowledge, meaning what the organization knows about how it builds software, is maintained as versioned, machine-readable `CLAUDE.md` files and skills. Dmitri's team would move its conventions into those two forms and keep them under version control. Two Build plays match this need, "The CLAUDE.md" and "Skills as institutional knowledge," and neither has prerequisites.